# How to start using Claude Mythos 5.2

Claude Mythos 5.2 has the same capabilities as Claude Fable 5.2 but limited access.

**Step 1: Request access.** Only organizations verified through Anthropic's verification programs can use the model. The Cyber Verification Program is one such program. Either apply to the one that fits your use case or ask your account team.

**Step 2: Choose a platform and set the ID.** The Claude API, Claude Models on Google Cloud (Anthropic managed), Claude Models on Google Cloud (Google managed), and Claude in Microsoft Foundry all take the plain ID. On Foundry the model is served on Anthropic infrastructure. In Python:

```python
model = "claude-mythos-5-2"
```

**Step 3: On Amazon Bedrock, use an inference profile.** Bedrock serves the model solely through the `bedrock-runtime` endpoint and identifies it by an inference profile ID, for example:

```python
model = "global.anthropic.claude-mythos-5-2"
```

Claude Fable 5.2 follows the same Bedrock pattern: `bedrock-runtime` only, with an ID such as `global.anthropic.claude-fable-5-2`.

**Step 4: Estimate cost.** Prices match Claude Fable 5.2. A million base input tokens cost $8 USD and a million output tokens cost $40 USD. Cache writes run $10 per million for the 5-minute kind and $16 for the 1-hour kind, and cache reads are $0.20 per million. A team coming from Claude Mythos 5.1 pays less per token, since that model costs $10 per million input tokens and $50 per million output tokens.